Following a colleague's maintenance checklist, a developer at a marina-booking service opens the admin page for the early connection between Claude and the berth calendar. The checklist says to look under **Connect tokens**, but the page has no such section.

The missing section identifies a research preview MCP tunnel in claude.ai. Any one of three signs on the tunnel's page marks this kind of tunnel: a **Beta** badge, the label **Beta token**, or the absence of a **Connect tokens** section.

Such a tunnel has its own path for upgrading from research preview, and the developer should review it before applying the standard Claude Enterprise procedures for expiry and renewal. One thing outranks even that review: if a tunnel credential has leaked, responding to the leak comes first, on a research preview tunnel as on any other.